Research-oriented validation is the term Anthropic's Founder's Playbook for AI-native startups uses for a founder's main goal during the Idea stage, the research phase that kicks off a startup. It means assembling solid evidence on two points: that a real problem exists, and that the founder's proposed solution effectively addresses it. The playbook places this work before any commitment of resources to building.